The user preferences endpoint in the Compliance API (beta) stopped returning saved instructions for certain members on January 5, 2027. Those members look as if they have no instructions, and saving new ones later does not change that appearance. The change touches some, not all, of the members in two groups: people who were part of a domain claim, and people who started moving their personal account's data into an organization.